A fourth-grade teacher knows her topic but can only think of questions that students could answer by looking up a date. The `k12-lesson-plan-creation` skill for Claude for Teachers has Claude draft a compelling question, one that could anchor a multi-day social studies unit, when the teacher provides none.

Four tests apply. The question must be genuinely contestable, not a yes/no or factual lookup. It must be civically or humanly resonant, so that students feel it matters. It must be answerable through historical evidence, and its complexity must suit the grade band. For her 3–5 band, one example is "What made the American Revolution possible?" The range runs from "Why do people move to new places?" for K–2 to "Did Reconstruction succeed or fail — and for whom?" for 9–12.